**Pilot batch for an eval rubric**

A pilot batch is a small set of cases, five for example, that the grader of an eval for a Claude-powered application scores before the grading method is accepted. Each grade is placed beside the output that earned it, and a person reads the pairs. The batch exists because a rubric, the list of criteria the grader applies, can seem sound as written while rewarding behavior nobody wanted. Looking at what the grader really does is the only means of finding that fault.